A developer maintaining a tutoring company's desktop app has been asked to add several Zoom meeting features this quarter and dreads learning a new approach for each. The partner-built Zoom plugin's skill for the Zoom Meeting SDK for Windows describes a universal three-step pattern that it says works for all features. First, get the feature's controller, a singleton, from the meeting service. Second, implement that controller's event listener, following the observer pattern, with all required methods. Third, register the listener with `SetEvent()` and call the controller's methods to use the feature. With audio, the three steps look like this:

```cpp
IMeetingAudioController* audioCtrl = meetingService->GetMeetingAudioController();

class MyAudioListener : public IMeetingAudioCtrlEvent {
    void onUserAudioStatusChange(IList<IUserAudioStatus*>* lst) override {
        // React to audio events
    }
    // ... implement all required methods
};

audioCtrl->SetEvent(new MyAudioListener());
audioCtrl->MuteAudio(userId, true);
```

The skill's full guide is `concepts/sdk-architecture-pattern.md`.